Three sets of values can end up in the `anthropic-beta` header when the Anthropic Terraform provider lists vaults. The first is `managed-agents-2026-04-01`, which is sent every time and needs no configuration. The second is whatever the provider itself has in its `betas` setting. The third is for extra values wanted on the vault listing, and these come from the optional `betas` argument, a List of String, of the `anthropic_beta_vaults` data source. A block that omits the argument still sends the first value:

```hcl
data "anthropic_beta_vaults" "all" {}
```